The Compliance API from Anthropic carries one irreversible cost when it is turned off: activity and transcripts that aren't captured during the off period can't be recovered later. Turning it back on doesn't repair the gap, since Activity Feed recording (organization-wide activity events) and local session transcript capture for Claude Enterprise organizations pick up only from that point. Access Transparency events for enrolled organizations are the exception, because they continue to be recorded and become readable once the Compliance API is on again.